An owner who wants to fix a cost code on a Claude project so that nobody else can alter it has no way to do so in the current beta. Edit access to a project carries the ability to change its codes and to clear any that aren't required. This is how editing works for project tags, the Claude Enterprise beta feature for reporting spend by code: you can't lock a tag. Projects on the new version of projects (beta) differ, since tagging there is limited to the creator.